The string that Amazon Bedrock's `bedrock-runtime` endpoint expects for a Claude model has something in front of `anthropic.`. Starting from a base model ID like `anthropic.claude-opus-5-5`, a developer adds a prefix, with `global.` and `us.` as two examples, and passes the result:

```text
global.anthropic.claude-opus-5-5
```

A base model ID preceded by such a prefix is called an inference profile ID. Each model has its own listed prefixes.